**Making Claude ask before each connector tool use**

Enterprise admins can remove standing approvals for connector tools in Claude's merged chat and Cowork experience, so that Claude requests permission on each use. The restriction has gaps: it doesn't reach scheduled tasks, nor tasks that run on a member's computer in Automatically approve mode. For cloud scheduled tasks, the connector policies Needs approval and Blocked are the way to constrain a tool. The switch that removes standing approvals, when turned off in Organization settings, is Always allow for connector tools.